Copy the token right away when setting up a Claude Code cloud scheduled task that outside systems, such as a monitoring tool or a CD pipeline, will start over HTTP. It is displayed just once. After you select **API** as the trigger and press **Create**, the value is presented in the **API token** dialog and must be copied while that dialog is still open. This task type, previously known as a routine, is a research preview feature.